# Change request: attaching a customer-managed key to one workspace

**Product:** Claude Platform. **Feature:** customer-managed encryption keys (CMEK), which encrypt stored data under a key the customer manages.

**Current state.** The organization runs on legacy zero data retention (Legacy ZDR), and its workspaces include the default workspace and one named `reporting`.

**Proposed change.** Attach the organization's key to `reporting` only.

**Eligibility check.** A workspace can take a key in exactly two configurations: Standard data retention, which keeps data for 30 days, or Enterprise Frontier Safeguards (EFS), which is in beta. As it stands, `reporting` has neither, so this request moves it to Standard data retention.

**Procedure.** All three actions belong to the attach step of CMEK setup:

1. Switch `reporting` to Standard data retention.
2. Attach the key.
3. Accept the data retention terms.

**Scope of impact.** CMEK adoption in a Legacy ZDR organization happens one workspace at a time. Every workspace other than `reporting` continues under Legacy ZDR after the change.

**Reversibility.** Approvers should treat the retention switch as permanent for `reporting`. With the key in place, the workspace's data retention can no longer be turned off.

**Excluded on purpose.** The default workspace receives no key under this request. A key there would lock retention on for the default workspace, and the lock would extend to requests from people who never picked a workspace. Whoever performs the attach step should confirm the workspace name before attaching.